To feed results from a repository file index into Claude Code's `@` path autocomplete, you need a small wrapper that pulls the typed text out of the JSON on stdin and passes it to your search tool. In the Bash below, `jq -r '.query'` does the extraction, and `your-repo-file-index` stands in for the file search command you actually use.

```bash
#!/bin/bash
query=$(cat | jq -r '.query')
your-repo-file-index --query "$query" | head -20
```

Point the `command` field of the `fileSuggestion` setting at the script:

```json
{"fileSuggestion": {"type": "command", "command": "~/.claude/file-suggestion.sh"}}
```